**Q: I'm reviewing our Claude Approvals policy before we let approvals carry over between pushes. Could an author slip in a change to a protected file after getting approved?**

Yes. If the `reuse` key in `.claude/approvals.yml` keeps people's approvals after a push that changes the diff, a pull request's author can get an approval first, then edit a protected file, and merge that edit without human review. The earlier approval is still counting even though it was given before the edit existed.

To close the gap, add a rule for that file to the policy. With that rule in place, the earlier approval stops counting. Check this case before you rely on `reuse`.